An insurance-quote comparison site has drafted a one-evening plan for swapping the key that signs its agents' tokens: generate a new key, switch the servers, delete the old key. Nothing has leaked, and four partner gateways verify those tokens.

For agent identity in self-hosted Claude Managed Agents, a planned key change follows a different order. Receivers, the MCP servers or gateways that get the tokens, check them against public keys that the operator publishes. The rules are:

1. Publish the new key.
2. Wait until every receiver has it, in this case all four gateways, before the servers sign with it.
3. Keep the old key published until its tokens expire. The relevant setting is `published_key_files`.

These rules cover planned changes only. A leaked key is handled differently: the operator right away publishes a key set that holds only a new key.